A vendor that has built an integration with the Claude Compliance API has a way to become a partner: it can apply. Anthropic extended this invitation to security, compliance and IT platforms in its May 21, 2026 article "Claude now works with more security and compliance tools". What applicants seek to join is Anthropic's network of integration partners for Claude.